**No event fires when a customer clicks Unlink**

A back end that waits to be notified of disconnections will wait indefinitely: Anthropic delivers no webhook event for them, and the developer's inbox stays empty too. This holds whenever a customer unlinks an app from the Linked platforms page of their Claude Console. Apps built on Linked billing, the Claude Platform beta for billing Claude API requests to a customer's organization, therefore need their own answer to how often they verify that every customer remains linked.